When the SDK consoles or the reference MCP servers in anthropics/commerce-agents start with their default settings, the backend they load is the ACME store demo. That demo shows a shopper-facing storefront agent and a merchant portal agent sharing a single catalog, built from the built-in components alone. ACME is fictional, and its code sits in the `examples/retail` directory of Anthropic's repository, where it is called the retail example.